A quality lead who coaches a support team wants the survey results and the transcripts from the company's Zoom virtual agent, and asks an engineer which calls return them. Two Report operations in the Zoom Virtual Agent API fit, according to the endpoint inventory in the Zoom plugin, a partner-built Claude plugin:

```
GET /virtual_agent/report/surveys      # GetZVASurveys
GET /virtual_agent/report/transcripts  # GetZVATranscripts
```

The surveys path gets ZVA surveys under the operation ID `GetZVASurveys`, and the transcripts path gets ZVA transcripts under `GetZVATranscripts`, with ZVA meaning Zoom Virtual Agent. Each is appended to the base URL `https://api.zoom.us/v2`. Scope names in this API are defined per operation and are frequently granular, so the engineer confirms the exact scopes for both on their API Hub operation pages before implementing.